A novel-outlining tool on Claude Haiku 5.5 has authors stuck with a 400 error, "The block is bound to a different conversation." The developer wants those chats to continue without writing code that removes the model's earlier reasoning, its thinking blocks, from stored histories.

The Claude API has a beta control for this prefix mismatch. The request carries the `thinking-binding-controls-2026-08-01` beta header and sets `thinking.block_binding.prefix_mismatch_behavior` to `"drop_block"`:

```json
{
  "thinking": {
    "type": "adaptive",
    "block_binding": {"prefix_mismatch_behavior": "drop_block"}
  }
}
```

Sending them once isn't enough. The header and the setting both go on the retry and on every later request in that conversation, so the developer stores a flag with each affected chat. The `"adaptive"` type matters too: on Claude Haiku 5.5 and Claude Sonnet 5.5, `block_binding` works only with `thinking: {"type": "adaptive"}`.